A freelance integrator named Hana has finished a project for a hotel chain, and the chain's MCP server still sits in her list with a saved login. She assumes she has to reconnect to it before she can sign out.

Reconnecting is unnecessary in the MCP Inspector web client. A server with stored credentials, connected or not, has a **Clear OAuth** button on its card in the server list. There is also a **Clear OAuth** icon in the header, beside **Disconnect**. Hana can find the hotel server's card, press **Clear OAuth**, and confirm.

The condition for these controls is that credentials are stored for the server. Each one asks for confirmation and says whether the grant, meaning the access she approved at the authorization server, will be revoked as well.